**Design note: planning multi-agent work around Claude Code 2.1.271**

*Scope.* This note records how Claude Code 2.1.271, released September 14, 2026, affected designs that spread a task over several agents.

*Sizing.* Dynamic workflows come in sizes that guide how many agents are used. The release changed the default size to small on Pro plans. It also lowered the guideline for the medium size from 15 agents to 10. A plan that assumed 15 agents at medium size was written against the older guideline and should be revised.

*Usage limits.* Earlier versions dropped the affected agents when the user hit a usage limit during a dynamic workflow. Version 2.1.271 made the workflow pause and then continue automatically at the reset. A design should therefore treat the limit as a delay in the schedule.

*Reporting results in auto mode.* In auto mode, a safety classifier reviews actions. The release gave subagents a dedicated hand-back call for reporting to the caller, and the classifier reviewed that call. This took the place of reviewing the subagent's last message after the fact. The change was specific to auto mode.

*Agent code written with the bundled skill.* Teams that have Claude Code write agent code should note two updates to the bundled `claude-api` skill. It was changed to enable `eager_input_streaming` on streaming custom tools. It was also changed to start deliverable-shaped Managed Agents work, meaning work that aims at a finished product, with `user.define_outcome`.